A prior disclosure, sale, offer for sale or public use can end an invention's patentability outright, or set running a clock that nobody can halt. For that reason, checking these events is ranked as the most time-sensitive step of a first-pass invention screen. The step is Screen 4, covering public disclosure and bar dates, in `/ip-legal:invention-intake`, which Anthropic includes in the ip-legal plugin of its claude-for-legal repository.